**Q: The elicitation link is on an amazonaws.com host, so it's safe for my app to prefetch it, right? This is Managed Agents on Bedrock.**

No. In the beta Managed Agents API on Amazon Bedrock, the MCP server writes both the link and the message of a `type: "url"` request in an `agent.mcp_elicitation` event. The service checks the link's form and host, not the page it leads to. Every AWS account shares that host, so it shows neither who made the link nor where it goes.

Treat link and message as untrusted. Show the person the whole link and `mcp_server_name`, the server that asks. Don't fetch or open it until the person chooses to, and then use a browser view that neither your application nor a model can read.